To hand finished results back to the model after it has paused for running tool calls, a developer using the Claude Messages API sends two kinds of `tool_result` in the following request. Each ready result is matched to the call that it belongs to by that call's `tool_use_id`, and the model's `wait` call receives a `tool_result` of its own. These are the reply rules for the wait tool, `WaitTool20261101`.